**Why a timeout refuses a call but a missing script doesn't**

A hook that times out gets the call refused, yet a hook whose script is missing usually lets the call move on to permission checks. Rare exceptions to the second outcome exist, and it covers other failures besides a missing script. You see this split in Claude Code v2.1.329 or later for calls made from Claude's JavaScript in experimental Code Mode. It is the default for `command` and `http` `PreToolUse` hooks, meaning the behavior you get when the hook has no `onFailure` value.